**Rules and their exceptions in Claude Managed Agents**

Several statements about Claude Managed Agents (beta) are correct only with their qualifier attached. Each entry gives the rule, then whatever limits it.

**Default permission policies.** A permission policy controls which tool calls can run. *Rule:* in the API, the agent toolset defaults to `always_allow` and MCP toolsets to `always_ask`. *Exception:* on Amazon Bedrock, either kind of toolset is assigned `auto` when the request names no policy. *Exception to that:* where `auto` isn't available, Bedrock assigns `always_ask`.

**Running custom tools.** *Rule:* your application executes a custom tool call if `evaluated_permission` is `allow`, or if it is `ask` and you approved it, and in no other case. *Exception:* a call that has already closed, for instance after an interrupt, is skipped even then.

**Zero data retention.** *Rule:* Managed Agents is not eligible for ZDR. Sessions hold state, and transcripts are kept until you delete them. *Exception:* self-hosted Managed Agents under Legacy ZDR, and only that.

**HIPAA.** *Rule:* Managed Agents is not eligible. *Exception:* none; the status extends to all sub-features, permission policies among them. The endpoints concerned are `/v1/agents`, `/v1/sessions` and `/v1/environments`.

The last two entries are easy to blur together. Self-hosting appears as a qualifier for ZDR, tied to Legacy ZDR, and does not appear as a qualifier for HIPAA.